After widening the lead investor column, a consultant finds that her deals table now sits off to one side of the slide.

The funding-digest skill in the S&P Global plugin tells Claude to center the table horizontally and never to left-align it to the slide edge. The formula is `x = (slideWidth - tableWidth) / 2`. With the skill's 16:9 slide width of 13.33", a 12" table gets `x = 0.67` and a 12.5" table gets about 0.42".

```javascript
const SLIDE_W = 13.33;
const TABLE_W = 12.5;
const TABLE_X = (SLIDE_W - TABLE_W) / 2; // ≈ 0.42"

slide.addTable(tableRows, {
  x: TABLE_X,
  y: tableY,
  w: TABLE_W,
  colW: [1.8, 0.9, 0.9, 0.9, 1.0, 1.1, 1.2, 1.6, 0.7],
});
```

The `colW` values, the column widths, can be adjusted as needed, but `TABLE_X` must always be recomputed as `(SLIDE_W - sum(colW)) / 2`.